# How a browser use batch relates to its two neighbors

A batch action in Claude's browser use tool (`browser_toolset_20260801`) is an assistant turn containing several member calls. It resembles two other patterns on the Claude API, and the differences decide how you write the handler.

## Compared with parallel tool use

The response shape is the same: multiple `tool_use` blocks in one turn. Execution differs. Browser calls run one at a time in the order listed, never concurrently. At the first failure you stop, put your own error text in that call's result, and answer all remaining calls with `is_error: true` and exactly `Not executed: an earlier action in this turn failed.`

The parallel tool use switch also governs batches. With `disable_parallel_tool_use` set to `true` in `tool_choice`, a turn has at most one member call. Choose it when your executor can handle only a single call per round trip, and expect more round trips in exchange.

## Compared with the computer use tool

Browser use inherits the computer use batch contract, with two exceptions.

| Aspect | Browser use |
| --- | --- |
| One `tool_result` per `tool_use` in the next `user` message | Carried over |
| Halt text | Differs; use the sentence above |
| `content` of a successful result | Differs; see below |

Successful content depends on the member. For `new_tab`, `switch_tab`, `close_tab` and `list_tabs`, it is a lone `browser_state` block, the block that reports tab state, with neither text nor image. For every other member, a `browser_state` block is an optional addition to the text or image.

To learn where a cache breakpoint placed inside a batch takes effect, consult the `cache_control` row in the computer use tool's parameter table, which covers this for browser use as well.